Typing "/" in a Claude chat, or clicking the "+" button, is how you call up a skill once your account has the unified Plugins page. The separate Skills tab is gone under this arrangement because skills work as plugins, yet you keep the ability to share them. Free, Pro, Max, and Ultra users have the new arrangement now; Team users begin to receive it November 30, 2026, and Enterprise users in the weeks after that.